Letting LLMs and agents connect to outside data sources and tools, as part of a universal standard for model-to-world interactions, is the stated goal of the Model Context Protocol (MCP) open source project. The goal is pro-competitive, but pursuing it can still involve antitrust risks. Avoiding those risks is the purpose of the project's Antitrust Policy.